# Glossary: six terms in an MCP connector request and response

These entries describe the MCP connector, a beta feature of the Messages API that reaches remote Model Context Protocol (MCP) servers directly.

**Server definition.** One entry in `mcp_servers`. A request may list several, which is how one call uses tools from more than one server.

**MCP toolset.** An entry in `tools` of the form `{"type": "mcp_toolset", "mcp_server_name": "<server name>"}`. Each listed server needs its own, so three servers mean three toolsets.

**Tool description.** The text that, together with the tool's name, guides a model such as `claude-opus-5-6` when many tools are available. Clear, specific descriptions improve selection accuracy.

**`defer_loading`.** A setting to consider alongside the Tool search tool once there are dozens of tools across several servers. Together they surface only the tools that are relevant to each query.

**`mcp_tool_result` block.** The response block that carries a tool's output in the fields `type`, `tool_use_id`, `is_error` and `content`. With `mcp-client-2026-11-21` as the only MCP beta header, `content` can hold images next to text:

```json
{
  "type": "mcp_tool_result",
  "tool_use_id": "mcptoolu_014Q35RayjACSWkSj4X2yov1",
  "is_error": false,
  "content": [
    { "type": "text", "text": "Revenue by quarter" },
    {
      "type": "image",
      "source": {
        "type": "base64",
        "media_type": "image/png",
        "data": "iVBORw0KGgoAAAANSUhEUgAA..."
      }
    }
  ]
}
```

Images reach Claude before application code can inspect them and can contain text meant to steer it, so connect only servers you trust.

**Placeholder text block.** The `text` block that appears where the API left an image out. Both the developer and Claude receive it, and the response carries on. It says that an image was left out, but the wording can change, so code should test a block's `type` and never compare the string.